The Claude Code Analytics API and its counterpart, the Claude Enterprise Analytics API, report usage and cost as aggregated figures. Anthropic aims both at IT, FinOps, and platform teams. They form a family apart from the Compliance API, which serves per-event records. The analytics APIs have different keys and their own provisioning, so setting up the Compliance API does not set them up.